Two servers sit on Tomasz's task list at a furniture manufacturer. One is a new Model Context Protocol (MCP) server for parts lookup. The other is an older MCP server, running over a stdio transport, that already pushes diagnostic messages to its client. He wants to see what both are doing at runtime and had planned to copy the old approach into the new code.

The old approach is MCP Logging, which is deprecated as of protocol version `2026-07-28`. New implementations SHOULD NOT adopt it, so the parts lookup server should leave it out. Existing implementations SHOULD migrate, and there are two named destinations: logging to `stderr` for stdio transports, or OpenTelemetry for structured observability.

Since the older server uses stdio, writing its logs to `stderr` fits. If Tomasz wants structured observability, OpenTelemetry is the recommended choice.